Aarash Heydari, a Perplexity infrastructure engineer, described in Anthropic's customer story how the answer engine adjusted Claude: "We've customized Claude so that we can align these outputs with our ideal vision of how an answer should be presented." He qualified this by saying, "But even out of the box, the answers from Claude 3 Opus are excellent, and our users are happy with them."